**Giving PowerShell commands more time in Claude Code**

When a foreground PowerShell command times out in Claude Code, the fix uses variables whose names begin with `BASH_`, because PowerShell and Bash share one set of timeout rules. Change the two-minute default through `BASH_DEFAULT_TIMEOUT_MS`, or lift the ten-minute cap on the timeout Claude requests through `BASH_MAX_TIMEOUT_MS`; each takes milliseconds. A different time limit applies to commands running in the background of an unattended session, for example an Agent SDK application or a cloud session.